**Q: I've negotiated plenty of vendor deals and usually ask for time to fix a breach before termination. Does the Small Business plugin's contract-review example make the same ask?**

Yes, it recommends a cure period, a set time to fix a breach, of 15 days. The worked SaaS example for the contract-review skill in Anthropic's Small Business plugin flags as yellow the clause "Vendor may terminate this Agreement immediately upon Customer's material breach." It gives three reasons: the customer has no chance to fix the breach, "material" is not defined, and access to data could be lost mid-project. The suggested language allows termination only "...upon written notice and Customer's failure to cure such breach within fifteen (15) days." Yellow in this example means negotiate if possible.